The **Marketplaces** tab in Claude Code's `/plugin` panel shows every plugin marketplace you have registered, together with each one's source. Selecting a marketplace opens four actions: browsing its plugins, updating its listing, turning auto-update on or off, and removing it. Removal can also uninstall the plugins you installed from that marketplace.